# Questions about rejected late results in the Claude Messages API

With async tools, a late result is a `tool_result` that follows an earlier result of the same custom tool call.

**I trimmed my history, and a late result now fails. Why?**
The trim may have removed the call. The 400 error ``unexpected `tool_use_id` found in `tool_result` blocks`` appears when a result isn't the first for its call and `messages` have no async call with that ID. Discarding the messages before a `compaction` block can do the same.

**How do I recover?**
Put the missing messages back from your own copy, including the call and its results. Without a copy, remove all of that call's results.

**Nothing was trimmed. What else can hide the call?**
The `tool_use_id` may be wrong, in which case you correct it. Or a message thread may contain the call. Then the late result belongs before any text in the first message of the continue request.

**The call is present, but the error is `was sent after the call ended`.**
The call already had a running result (`status: "running"`) followed by a final result. A call takes no results beyond its final one, so drop the result that arrived afterward.

**Does Claude see output that I drop?**
No. Dropped output doesn't reach Claude. When Claude still needs it, supply it as the result of a later tool call, for example a call to a tool that reports the work's status.